**Q: Will Claude for Government tell me before I run out of usage, or do I only find out at the limit?**

Yes, it can warn you ahead of time, provided your app is recent enough. Claude for Government release 2026.12.22.1 added warnings that appear when a member nears a usage limit. The warnings covered two limits, the 5-hour limit and the 7-day limit, and they were added in Chat, Cowork, and Code. The release tied them to Claude Desktop 19.56994.0 or later, so if you approach either limit and see no warning, check whether your Claude Desktop version is older than 19.56994.0.